**I maintain a Claude Code plugin and would like it to stay switched off until someone chooses to use it. Is that possible?**

It has been since Claude Code 2.1.154. Declare `defaultEnabled: false` in the plugin's `plugin.json` or in its marketplace entry, and users turn it on with `/plugin` or `claude plugin enable`. One exception applies: dependencies of enabled plugins are still enabled automatically, so your plugin gets switched on if an enabled plugin depends on it. The same release changed the Discover tab in `/plugin`, which began pinning plugins whose relevance signals match the current directory and marking them with a "suggested for this directory" annotation.